**Our finance lead asked me a simple question and I froze: do we get charged when a safety classifier declines a Claude API request?**

Sometimes. Two things decide it: timing and category.

A classifier refusal is an HTTP 200 response with `stop_reason` set to `refusal`, and it can end the response either before any output or partway through. If it arrives partway through, it is billed, even though the right handling is to discard the partial text. If it arrives before any output, the category matters, because certain categories are billed at that point too. The category is the policy area reported in `stop_details.category`, and it can be `null`.

An empty `content` array therefore doesn't prove that the request was free. Record the category and `usage.output_tokens` for each refusal, so that you can compare them with Anthropic's pricing for refusals.